**Q: I'm new to generating UIs with Claude, and I keep hearing that AI-made pages have a recognizable look. Does Anthropic spell out what to steer away from?**

It does. Anthropic's `<frontend_aesthetics>` prompt, a set of design instructions for Claude published in the November 12, 2025 article "Improving frontend design through Skills," names four generic AI-generated aesthetics. They concern fonts, color schemes, layouts and a lack of character specific to the context. Inter, Roboto, Arial and system fonts are the overused families, and purple gradients on white backgrounds are singled out as the clichéd scheme.

```
Avoid generic AI-generated aesthetics:
- Overused font families (Inter, Roboto, Arial, system fonts)
- Clichéd color schemes (particularly purple gradients on white backgrounds)
- Predictable layouts and component patterns
- Cookie-cutter design that lacks context-specific character
```